**Starting a TypeScript MCP server project from an empty folder**

*Q: I'm new to this. Which packages do I install to begin an MCP server in TypeScript, and where does my code go?*

The Model Context Protocol (MCP) weather server quickstart, which needs Node.js 24 or higher and the TypeScript MCP SDK 2.0.0 or higher, sets the project up like this on macOS or Linux:

```bash
mkdir weather
cd weather
npm init -y
npm install @modelcontextprotocol/server zod
npm install -D @types/node typescript
mkdir src
touch src/index.ts
```

The regular dependencies are `@modelcontextprotocol/server` and `zod`, while `@types/node` and `typescript` are dev dependencies, installed with `-D`. Your server code goes in `src/index.ts`. In Windows PowerShell the npm commands are identical; create the folders with `md weather` and `md src`, and the file with `new-item src\index.ts`.